**Surely a one-line goal is enough for computer use? I give Claude Sonnet 5 the objective and it works out the right actions.**

For complex tasks, don't count on that. A limitation of Claude's computer use tool is tool selection: while generating actions, Claude might make mistakes or hallucinate about which tool to use, and it might solve a problem through an action you didn't expect. Reliability might fall further in two situations, namely niche applications and work that involves multiple applications at once.

The remedy is careful prompting when the request is complex. If Claude picks the wrong on-screen element, positional wording such as "the blue Submit button in the bottom-right" and smaller steps are worth trying. Review and verify the actions and logs too, since that's where an unexpected step shows up.